A finite custom conversation retention period, once an organization sets one, governs the Compliance API's local session transcripts, meaning transcripts of sessions on users' machines. It applies even when it is shorter than the 6-year default. Lengthening the period afterward leaves already expired transcripts unrecovered. Any local session transcript that has to be kept beyond the period must be exported before it expires.